Time savings of 7%, 14%, and 47% on the typical task came from the same two changes in Anthropic's tests, on an internal physics set, HLE, and DRACO research tasks respectively. The physics score fell 3.0 points. On DRACO, where a single Claude Opus 5.5 agent ran at `medium` effort, median-task cost dropped 60% and the average score dropped 4.1 points. The two changes were saying that time matters and showing the model elapsed time with each request.